The Ravio MCP, which connects Claude to Ravio's compensation data, lists two tools for equal value categories and two check tools in the Claude marketplace:

```
create_equal_value_categories
add_role_to_equal_value_category
check_euptd_first_time_setup
check_euptd_readiness
```

The first pair is named for creating equal value categories and adding a role to one. The second pair shares the prefix `check_euptd`, with one name ending in first-time setup and the other in readiness.